**Q: Can a process sandboxed by srt on Windows escape by getting Task Scheduler or COM to launch something for it?**

The README of Anthropic Sandbox Runtime (srt) says that running under a distinct user SID (security identifier) structurally closes this class of escape, which it calls surrogate-spawn. It names Task Scheduler, `PROC_THREAD_ATTRIBUTE_PARENT_PROCESS` onto a broker-owned process, BITS, and out-of-process COM with `RunAs="Interactive User"`. Whatever the child manages to spawn out-of-band still carries the `srt-sandbox` SID. Connections that such a process makes itself stay under the Windows Filtering Platform (WFP) egress fence, and it has no rights on the calling user's files. Traffic that a system service carries for the process is a separate matter, which the README treats under known limitations. Windows support is alpha.